Budgets at a small publishing house are reviewed month by month, so the operations manager does not want daily or weekly caps cluttering her spending report.

In the Anthropic Terraform provider (public beta), the `anthropic_beta_effective_spend_limits` data source reports members' effective spend limits, and its optional `period` argument, a list of strings, restricts the report to the limit periods listed.

```hcl
data "anthropic_beta_effective_spend_limits" "monthly" {
  period = ["monthly"]
}
```

Leaving the argument out and passing an empty list give very different results. With `period` omitted, the data source returns one row per period that each member resolves a spend limit for. With `period = []`, it matches nothing. If she later wants every period back, she removes the argument rather than emptying it.